At a climbing gym, a wall-mounted kiosk builds training plans with Claude Opus 5.6. The developer streams a digest of Claude's reasoning to the screen so that climbers have something to read while they wait. In testing, the digest shows up only once the waiting is nearly over.

That timing is expected. The digest is the thinking summary, requested on the Messages API with `"display": "summarized"` in the `thinking` object. On Claude Opus 5.6 and Claude Sonnet 5.6, a streamed summary arrives after the reasoning ends, so it can't fill the time during which Claude is still working.

For that gap, Claude Platform has thinking titles, which give an app a short status line to show while Claude thinks. The kiosk can display a thinking title during the wait and show the summary when it arrives.